The test `stop_reason.type == "refusal"` is incomplete for a Claude Managed Agents (beta) `session.status_idle` event. A turn that a safety classifier refused can report `"end_turn"` in that field, and the test then passes it as completed. In Python, with `event` as a dict, the first check has this hole and the second adds `stop_details`:

```python
# Incomplete: misses a refused turn that reports "end_turn"
refused = event["stop_reason"]["type"] == "refusal"

# Checks both fields
refused = (
    event["stop_reason"]["type"] == "refusal"
    or (event.get("stop_details") or {}).get("type") == "refusal"
)
```

A match on either field identifies the refusal.